Eight TRES Finance report types export as a single `raw_data` tab, so column headers are what tell them apart. Transaction Ledger has basic transaction columns, Organization Wallets has wallet registry columns, Cost Basis Inventory has Sub TX Index and Is Taxable, and Cost Basis Stack has Purchase Date and Remaining Quantity. Asset Fiat Values has Price Source, ERP Post-Sync has roughly 8 columns including Sync Status, Rollup Breakdown has Rollup Parent TX Hash, and Cost Breakdown has COGS Lot columns. This mapping belongs to tres-report-analyzer, a skill in the TRES Finance plugin for Claude Code.